**Where an agent's per-run cost lives**

The opener of an agent prompt is the block of instructions at its start. When a team sets out to reduce the cost of a Claude-powered agent, an opener full of outdated ritual is an inviting target. Whether it drives the bill is a separate question. A prompt audit finds flaws in the text, and the price of those flaws shows up only in measurement.

One measured case illustrates the gap. The opener demanded three turn-inflating habits:

- writing plan files,
- re-reading after every edit,
- running the full test suite after every change.

The audit rated cleanup as a clear cost win, and the point prediction for the cleaned cell was roughly a 32% reduction. An 80% cost interval was registered beforehand for each of the two cleanup cells, the configurations under test. Both came in above the top of their intervals, and the cleaned opener produced no saving.

An easy explanation would be that the instructions had never been followed. An engagement census, which checks run by run whether instructions were acted on, supported that only in part. A forced-reasoning ritual was fully ignored, but the plan-file instruction was obeyed in 17 of 20 runs. Scaffolding that the model really followed was removed along with the rest, and cost still did not fall.

What bound cost in that case was the number of turns in a run and the growth of the context, and removing opener text did not relieve either constraint. For any other agent, the same question has to be settled by measuring on its own eval.